**Telling apart Zoom Windows SDK authentication failures**

Four kinds of failure are distinguished in the Windows SDK authentication example of the Zoom plugin in Anthropic's `knowledge-work-plugins` repository. An empty SDK key or secret shows up as `AUTHRET_KEYORSECRETEMPTY`, an invalid JWT (JSON Web Token) as `AUTHRET_JWTTOKENWRONG`, a timed-out authentication as `AUTHRET_OVERTIME`, and a network connection issue as `AUTHRET_NETWORKISSUE`. Success arrives as `AUTHRET_SUCCESS`. The listener switches on these codes inside `onAuthenticationReturn`, whose parameter `ret` has the type `AuthResult`.

```cpp
case AUTHRET_JWTTOKENWRONG:
    std::cerr << "[AUTH] ERROR: JWT token is invalid" << std::endl;
    break;
```